`cache_creation_input_tokens` is the Claude API usage field to inspect when checking whether a prompt cache entry was written. A value of 0 on a request that carries a `cache_control` marker may mean only that the prefix is too short. Each model has a minimum cacheable prefix length, and a prefix below it is silently left uncached: the request returns normally and no error is raised. Compare the token count of the prefix with the minimum for the model in use before changing anything else.